Two deployments of the same ticket drafting bot behaved differently. In one, conversations stayed on the backup model after a decline. In the other, whose requests use customer-managed encryption keys, the first-choice model ran again on every turn. The staying behavior is sticky routing, part of the Claude API's server-side fallback beta (`server-side-fallback-2026-07-01`), which retries refused requests on another model. It depends on a small record: a hash of the conversation's start plus the model's ID. The conversation's content is never stored.

With customer-managed encryption keys, or under zero data retention (ZDR), that record isn't written at all, so those requests have no sticky routing. No change to the bot's prompts will turn it on. The second deployment should budget for the requested model running each turn, with every attempt counting against its own model's rate limits.